# Annotated commit log: a research agent on Claude Sonnet 5.5

Each commit below removed one 400 from an agent that calls `claude-sonnet-5-5` on the Claude API.

**1. "Change the advisor model."** The agent's executor (the model running the task) is Claude Sonnet 5.5, and the advisor tool's `model` was Claude Opus 4.7. With this executor, Claude Opus 4.8, Claude Opus 4.7, Claude Opus 4.6, Claude Sonnet 5 and Sonnet 4.6 all return 400 as advisors.

**2. "Stop forcing the search tool."**

```diff
- "tool_choice": {"type": "tool", "name": "search"}
+ "tool_choice": {"type": "auto"}
```

The error was `tool_choice: type "tool" and "any" are not supported for this model.` It applies to Claude Sonnet 5.5/5.6, Claude Opus 5.5/5.6, Claude Fable 5.1/5.2 and Claude Mythos 5.1/5.2, including on `count_tokens` and Batches. The prompt now tells the model to search, and `strict: true` keeps arguments schema-valid. Structured outputs were the other option.

**3. "Hold effort constant in quick mode."** Quick mode turns thinking off with `thinking: {type: "between_tools"}`. Changing effort on a later message returned `messages.N: output_config.effort 'low' differs from the 'high' in effect before it; ...`. Claude Haiku 5.5 likewise rejects a per-message effort change with thinking off.

**4. "Freeze the system prompt and tool list."** Claude Sonnet 5.5 thinking blocks are bound to the conversation that produced them. Changing the system prompt, the tool list or an earlier message fails the history-editing check. With `prefix_mismatch_behavior` unset, such a request might or might not get the 400, so a passing test proves little.

**5. "Send `block_binding` only when thinking is on."** Claude Sonnet 5.5 accepts that field only with thinking on, so quick mode leaves it out.